A backend engineer already builds with the Claude API and now needs to turn support articles into numeric vectors for a search feature. She looks for an Anthropic model that does this job and cannot find one.

The Claude Cookbooks embeddings guide explains why: Anthropic does not offer its own embedding model. An embedding model converts a text string into a vector of floating point numbers, and for that task Anthropic has partnered with Voyage AI as its preferred provider for text embeddings. The engineer therefore gets her vectors from Voyage AI. The guide's route is to sign up on Voyage AI's website, obtain a Voyage API key, and request embeddings through either the official `voyageai` Python package or HTTP requests. Its recommended model options are `voyage-2`, the default, and `voyage-code-2`.